An application with its own request-building code can keep that code and still use Claude API message threads (beta), which let each turn upload only the newest messages. No helper object is required: cURL, the CLI and plain SDK calls all work. The application marks its first request with `{"type": "create"}`, saves the response `id`, and marks the next request with `{"type": "continue", "previous_message_id": ...}` using that `id`. Both objects are values of the `thread` request field, and each such request also carries the `message-threads-2026-08-12` beta header.